**If I change modes in my terminal, will the web app show stale info for my Remote Control session? And what if the session lives in VS Code?**

The app stays current. For a Claude Code Remote Control session, the mode dropdown in the web or mobile app displays the permission mode that the local session is in, even one you set from the terminal. It updates whenever the mode changes, whether you made the change in the app or in the terminal. The one exception is Bypass permissions, which the dropdown doesn't show.

Hosting the session elsewhere makes no difference here. Sessions hosted by the Claude desktop app or the VS Code extension report permission mode changes to claude.ai as they happen, just as terminal-hosted sessions do.